**Recognizing a `BetaExternalStorage` object**

A JSON body with `"type": "external_storage"` alongside the fields `id`, `created_at`, `updated_at`, `display_name`, `provider_config`, `setup_template_version`, `status` and `user_profile_id` matches the example 200 response from `POST /v1/organizations/external_storage/{external_storage_id}/activate` in the Claude API. That body is a `BetaExternalStorage` object, the record of a bucket in the organization's own cloud account that receives inference data from each Workspace it is attached to. The beta method that sends it back is Activate External Storage.